A project management startup finds that the issue tracker its customers use is already exposed through a Model Context Protocol (MCP) server. The lead developer wants the startup's Claude-based assistant to reach that server and has begun sketching connection code from scratch.

Claude Platform has a feature for this purpose. The MCP connector connects to MCP servers, so it is the feature to use when the goal is linking Claude to a server like the tracker's.

A second route exists for a team that wants to write the client side itself: building its own MCP client. The Model Context Protocol project publishes a guide for that at https://modelcontextprotocol.io/docs/develop/build-client. The developer's choice is therefore between adopting the MCP connector and continuing the sketch as a custom client that follows the guide.